**Preventing stale bootstrap responses in Claude for Microsoft 365**

A cache sitting between the Claude for Microsoft 365 add-in and the organization's bootstrap endpoint can reply with an older copy of the response, including an older `skills` array of admin-provisioned skills. This can happen even when the endpoint sends no `Cache-Control` header, since a cache may store a response that carries only `Last-Modified`. To stop caches from keeping the bootstrap response, have the endpoint send this header with it:

```http
Cache-Control: no-store
```